An office manager at a landscaping firm has been asked to help work out who the firm's best customers are. She needs to know which numbers to gather and where each one lives.

In Anthropic's Small Business plugin, the lead-finder skill builds an Ideal Customer Profile, a description of the best customers drawn from those who already pay. Its first step is to pull every customer with revenue attached, and the fields depend on where the records are:

- From QuickBooks: customer name, total revenue, first invoice date and average days to pay.
- From HubSpot: industry, size, source and deal cycle length.
- From an uploaded CSV: whatever columns exist.

Later steps rank customers on revenue, tenure and payment speed, then compare them on traits such as industry, size and how they arrived. A firm with only a spreadsheet export can upload it as it stands.